# Worked example: adding a large Claude Science project to Claude on Pro

A researcher on the Pro plan, who still has access to the standalone Claude Science app, wants to add a sequencing project of 14 GB to Claude.

She remembers hiding two figures, and hidden files stay behind. In the app she opens the project's **Files**, selects **Artifacts > Hidden**, chooses **Unhide** from each figure's menu, and quits the app before adding her work at claude.ai/move-claude-science.

Alongside the project she chooses the optional items: memories about her, her Specialists, her custom skills (drafts, uploads and GitHub imports) and her allowed websites, an option on Pro, Max and Ultra. Each Specialist becomes its own plugin that she can turn on or off. Her published skills are already in Claude, and featured connectors are included in Claude Science. Specialists and custom skills would stay behind on Team or Enterprise if the admin blocked custom skills, and with HIPAA compliance enabled skills, Specialists and memories don't come over.

The project arrives as classic projects, where Claude Science works. There are several, because a project over about 2,000 files or 10 GB may be split, with "(older chats)" or "(more files)" after the name.

The last screen lists a skipped 400 MB file and a 45 MB image. The general limit is 250 MB, and it is 30 MB for most images, for some other files and on Free. Some skipped files can be attached to a chat separately. Had a file within the limits been skipped for size, she would add her work again.

That screen would also list skipped skills or Specialists. She downloads the full report and uses **Add**, shown on Pro, Max and Ultra for some custom connectors, to avoid retyping one.